Accurate, up-to-date guidance is the reason that scaffolding a Claude Agent SDK app begins with reading documentation. Claude is told to fetch https://docs.claude.com/en/api/agent-sdk/overview using WebFetch, followed by one language reference (https://docs.claude.com/en/api/agent-sdk/python or https://docs.claude.com/en/api/agent-sdk/typescript, depending on the user's choice). Guides relevant to the user's needs round out the reading, among them Sessions, Subagents, MCP integration, Custom Tools, Permissions and Streaming vs Single Mode. This reading order opens the instructions of `/new-sdk-app`, the project-creation command in the agent-sdk-dev plugin of the claude-plugins-official repository.